Someone hoping for a special offer on a Claude plan such as Pro cannot get one by asking, because Anthropic keeps no standing discounts available upon request. The practical step is to sign up for Anthropic's newsletter or follow its official social media accounts. Official channels like these typically carry the announcement of the occasional limited-time promotion.